Agents running at once may return contradictory answers, and they may modify the same shared state or external systems. Without a clear strategy for resolving conflicting results, or without reliable coordination of those simultaneous changes, Anthropic's "Building Effective AI Agents" guide says not to run them in parallel. It gives the same advice where combining the outputs requires overly complex aggregation logic or degrades the results. These are among the guide's warnings about parallel workflow patterns.